**Q: I've worked with plenty of REST APIs, so I assume that changing an existing workspace member in the Claude API is a PATCH or PUT on the member's URL. Right?**

The URL is the member's own, but the method is POST. The Claude API's beta organization reference defines Update Workspace Member this way:

```
POST /v1/organizations/workspaces/{workspace_id}/members/{user_id}
```

Two of the Workspace Members endpoints use POST, and the path separates them. With `{user_id}` at the end, the request is Update Workspace Member. Without it, `POST /v1/organizations/workspaces/{workspace_id}/members` is Create Workspace Member. The update path is identical to the one used by Get Workspace Member (GET) and Delete Workspace Member (DELETE).